Plugins and plugin marketplaces gained support outside beta in version 2.20.0 of Anthropic's `ant` CLI, released on 2026-12-14. The beta plugins methods and commands stopped sending the `ce-plugins-2026-09-01` beta header, since the API no longer needs it. In both the SDK libraries and the CLI, the beta method and command that write a plugin's installation setting were renamed from `set` to `update`, matching their name outside beta. For beta callers of the SDK libraries, an installation setting's target lost its `organization_member` variant.